The `ic-memo` slash command, which drafts an investment committee memo in the private-equity plugin of Anthropic's anthropics/financial-services repository, accepts a company name as its argument. Its front matter declares the hint:

```
argument-hint: "[company name]"
```

When a name is supplied, the command tells Claude to use it. When none is given, Claude is instructed to ask the user for the target and for the materials that are available.